**Support reply: "We nulled the setting and runs keep starting"**

Thanks for sending the update body. Your Claude Managed Agents (beta) agent already stores a `multiagent_20261001` block, and your `agents.update()` call sent this:

```json
{"multiagent": {"type": "multiagent_20261001", "workflows": null}}
```

Dynamic workflows, the feature that lets the agent start workflow runs, stayed on because `null` is a reset instruction. It returns the key, along with every key nested inside it, to the default, and `workflows` is enabled by default. Whatever you had configured inside `workflows` went back to its defaults as well, so check that before you next use the feature.

Send this to switch it off:

```json
{"multiagent": {"type": "multiagent_20261001", "workflows": {"type": "disabled"}}}
```

You asked three follow-up questions.

*Do we have to resend the rest of the block?* No. When the type you send matches the stored `multiagent_20261001` type, the update is merged one level at a time and the keys you leave out hold their stored values. Each object that you do include needs its `type`, which is why both objects above have one.

*Will tonight's prompt-only deploy undo this?* It won't. An update with no `multiagent` key leaves the entire stored block as it was, and workflows remain disabled until some update enables them again.

*Why might a session from yesterday still start runs after the fix?* A session takes a copy of the setting when it is created, and later edits to the agent don't alter that copy. Sessions created after the update get the disabled setting.